**Q: I've heard that printing untrusted text can mess with a terminal. If I list tools from a sketchy server using the MCP Inspector's command-line tools, can it do that to mine?**

It can't. The MCP Inspector (v2) escapes terminal output in the CLI, in mcpdo and in the TUI. Control characters in anything a server sends are displayed as visible escapes, so your terminal never acts on them as escape sequences. That covers names, descriptions, results, resources and error messages.

If a hostile server hides an escape sequence inside a tool description, for example, you see the escaped characters printed in the output, and the server gets no control of the terminal that way.